To narrow the distance between financial output that merely looks right and output that is right, one AI company pairs finance practitioners with technical staff. At Rogo, former bankers, investors, and research analysts sit embedded with AI researchers and engineers. Their shared work covers four areas: model evaluation, prompting, artifact pipelines, and workflow design. Head of Product Strib Walker described the collaboration as translating real desk practice onto the capabilities of frontier models such as Claude.